**Support ticket: bare-metal batch job fails after a credential cleanup**

*Reported:* A nightly job on a bare-metal host calls the Claude API through Workload Identity Federation. Idira Secure Workload Access (SWA) issues its JWT-SVID, a short-lived token carrying the job's SPIFFE ID, and spiffe-helper writes it to the file named by `ANTHROPIC_IDENTITY_TOKEN_FILE`.

**Day 1.** The job got replies, yet the Claude Console's Authentication events tab listed no token exchange. That combination means the SDK used another credential. We asked the owner to unset both `ANTHROPIC_API_KEY` and `ANTHROPIC_AUTH_TOKEN` and run the job again.

**Day 2.** With those variables gone, the job attempted the exchange and received a `401` `authentication_error`. The owner offered to decode the token on a website. We declined, because a JWT-SVID is a live credential and must not be pasted into a web-based decoder. Claims get checked where the workload runs. On VMs and bare metal, that means running the command as the workload's user; in Kubernetes it would mean `kubectl exec` in the application container.

The owner ran this as the job's user:

```bash
jq -rR 'split(".")[1] | gsub("-";"+") | gsub("_";"/") | @base64d | fromjson
 | {iss, sub, aud, lifetime: (.exp - .iat)}' "$ANTHROPIC_IDENTITY_TOKEN_FILE"
```

The filter selects the payload segment, turns base64url into base64, decodes it, parses the JSON, and prints four fields.

**Finding.** `iss`, `sub` and `lifetime` had the expected values. The `aud` claim did not contain `https://api.anthropic.com`.

**Resolution.** The owner changed the setup to request the JWT-SVID with the Anthropic audience. On the next run Claude replied and a successful exchange appeared on the tab.